Telecom and entertainment are the two Claude for commerce examples that demonstrate fee handling, each with a customer storefront and a merchant portal over fictional data. In telecom, the storefront shows server-authored fee disclosures, and the merchant portal has protected regulated fees. In entertainment, the storefront shows all-in fee disclosures, and the merchant portal offers fee-preserving price moves. Claude for commerce is an open-source blueprint for a shopping agent and a merchant agent on Claude.